On Claude Code's interactive terminal login screen, opened by `/login` or during first-run onboarding, a configured login method may show up as a pre-selection that isn't enforced. Four other paths do apply it as a restriction: `/install-github-app`, `claude setup-token`, the Agent SDK, and the Claude Code VS Code extension. The setting that behaves in these two ways is `forceLoginMethod`, which limits the kind of account people can use.